**Q: We've got this internal web app that you can really only drive by clicking around in it. Can Claude operate something like that, and would we have to host the whole setup ourselves?**

The computer use tool on the Claude API fits this job. It is meant for situations where Claude has to interact with GUIs, web apps or other visual interfaces. Claude takes screenshots to see the interface, then issues mouse and keyboard commands to act on it.

Hosting can go either way, since computer use is available as a client-side or a server-side tool. In the self-hosted form, you run the environment that Claude interacts with. In the other form, the environment is Anthropic-hosted.